An online chess school writes an internal runbook for connecting its game-commentary service to the Claude API. The draft was copied from a team that uses SPIRE, while the school's identities come from a different SPIFFE issuer. The author must decide which steps to rewrite.

In Workload Identity Federation (WIF) with SPIFFE, only the SPIRE configuration steps are tied to SPIRE. The author replaces them by following the other issuer's own documentation for two things: its OIDC discovery endpoint and retrieval of JWT-SVIDs, the signed JWTs that carry a workload's SPIFFE ID. The issuer must also be set to populate `iss` and `iat`, which Anthropic requires and the JWT-SVID spec does not mandate.

Once those claims are present, the later stages apply to any SPIFFE implementation: configuring Anthropic, acquiring and using the token, and scoping the federation rule.